Keeping agents, sessions, and session history across restarts on your own Claude Managed Agents installation requires PostgreSQL, version 16 or newer. Leave the database out and everything is held in memory, gone the next time the server restarts. The program that writes this data is the same one that serves the API, runs the agent loop, and contacts the inference provider whenever the model is needed. In self-hosted Claude Managed Agents, that program is `cma-server`.